Recommending a restock and actually ordering one produce different outputs in StockPilot, the example inventory agent in Anthropic's `anthropics/cwc-workshops` repository. If no side effect was requested, Claude is to return an object called `ReorderDecision`:

```json
{"sku": "...", "reorder": true, "qty": 700, "supplier_id": "SUP-03", "expedite": true, "confidence": 0.85, "notes": "..."}
```

Placing an order instead means appending a record with `sku`, `supplier_id`, `qty`, `expedite` and `reason` to `/mnt/user/sinks/purchase_orders.jsonl`:

```json
{"sku": "SKU-0057", "supplier_id": "SUP-03", "qty": 700, "expedite": true, "reason": "below reorder point; 2.1d cover"}
```

Both shapes are specified by the reorder-policy skill.